An infrastructure engineer at an event-ticketing company has a checklist item that reads "split customer traffic from internal traffic." The company calls Claude through Claude Models on Google Cloud (Google managed), and she isn't sure what unit to split on.

The item exists because the company offers Enterprise Frontier Safeguards (EFS) to the venues it serves, its end customers. The general rule uses an external organization kept separate from the internal one, but two cases use something else instead:

- **Claude Models on Google Cloud (Google managed):** a separate project
- **Amazon Bedrock:** a separate account

She serves the venues from a separate project. The company has both a promptable and a non-promptable offering, and the two can share that project. On Amazon Bedrock, they could likewise share the separate account.